Rafael keeps a shortcut in his project, `tools/shell-setup`, which is a symbolic link to his `.zshrc`. He leaves Claude Code working on a long task with automated review in place of approvals, and returns to find it waiting for him to confirm an edit to that shortcut.

The pause is intended. `.zshrc` is a protected path, one of a small set of locations with special write rules in Claude Code. In `auto` mode, and in `plan` mode when the classifier reviews commands during planning, such writes are normally routed to the classifier, the model that reviews actions for the user.

There is an exception for links. When the symlink check resolves a write to a protected path, and the path Claude requested isn't itself protected, Claude Code prompts the user instead. Rafael should look at where the link leads, then approve or decline the write.